**Hook callback arguments in the Claude Agent SDK**

A hook callback in the Claude Agent SDK always receives three arguments. The first is input data, a typed object of event details, such as the tool's name and input for a `PreToolUse` hook. The second is the tool use ID. The third is a context, which differs by language: TypeScript provides a `signal` property, an `AbortSignal` for cancellation, while Python reserves the argument for future use.

```python
async def my_callback(input_data, tool_use_id, context):
    return {}
```

```typescript
const myCallback: HookCallback = async (input, toolUseID, { signal }) => {
  return {};
};
```